**Q: My understanding is that the Runway Dev plugin has separate tools for avatars and for the documents attached to them. Is that correct, and what are they called?**

That is correct. The Runway Dev plugin in the Claude marketplace lets a coding agent manage live-avatar resources in your Runway Dev account, and its tools fall into two groups.

Four tools work on avatars: `get_avatar`, `list_avatars`, `update_avatar` and `delete_avatar`.

Five tools work on avatar knowledge documents:

- `create_avatar_knowledge_document`
- `get_avatar_knowledge_document`
- `list_avatar_knowledge_documents`
- `update_avatar_knowledge_document`
- `delete_avatar_knowledge_document`

The groups are not symmetrical. The plugin's tool list includes a create tool for knowledge documents but none for avatars themselves. Guidance on integrating live avatars comes from the plugin's skills.